The developer of a piano-practice companion wrote two accounting paths, one for replies with a per-step token breakdown and one for replies without. She also adds a surcharge to her cost estimate on every turn that carries an old summary.

Both pieces can go. With the threshold compaction beta (`compact-2026-01-12`) enabled on the Claude Messages API, each response includes `usage.iterations`, the list of usage per sampling iteration, even when nothing was compacted. One path that sums the array handles every case.

The surcharge is wrong because re-applying an earlier `compaction` block (the summary returned by the API and passed back on later requests) incurs no additional compaction cost. An entry of type `compaction` shows up only when a new compaction is triggered during that request. On turns that merely resend the block, `usage.input_tokens` and `usage.output_tokens` remain accurate.